An administrator of Claude Desktop on third-party (3P) may want to choose the starting model without freezing the picker to a hand-written list. Listing models in `inferenceModels` defines what the picker offers, so the approach here is to leave that key unset, let model discovery supply every model it finds from the provider, and name the preferred one separately. The key for that is `defaultModel`, as in `{"defaultModel": "claude-sonnet-5"}`. It needs version 20.24353.0 or later. Update the devices first, since older versions don't recognize the key.